**What's the long number at the end of `claude-haiku-4-5-20251001`? Some sort of build hash?**

It's a date. Claude models released before the 4.6 generation carry a snapshot date in their model ID, written as year, month and day:

```text
claude-{name}-{major}-{minor}-{YYYYMMDD}
```

Reading your example from left to right, `haiku` is the name, `4` the major version, `5` the minor version and `20251001` the snapshot date, 1 October 2025. The complete string is the Claude API model ID for that pinned snapshot of Claude Haiku 4.5.

You won't find the date on newer models. The Claude 4.6 generation introduced a dateless format, which is why Claude Sonnet 4.6 is just `claude-sonnet-4-6`.